Microsoft Entra ID authentication is the method Claude Code uses for Microsoft Foundry when both `ANTHROPIC_FOUNDRY_API_KEY` and `ANTHROPIC_FOUNDRY_AUTH_TOKEN` are left unset. In that case Claude Code gets tokens through the Azure SDK default credential chain, which supports a variety of methods for authenticating local and remote workloads. No API key has to be stored. On a local machine, sign in with the Azure CLI:

```bash
az login
```